"Why does it want an array when I typed the right keyword?" asks the maintainer of a first-aid trivia bot. She had just swapped her list of backup models for a single word so that she would no longer have to name them, and the Claude API answered with a 400:

```text
fallbacks: Input should be a valid array
```

Her request uses server-side fallback, the beta feature that retries a refused request on another model, and it still sends the beta `server-side-fallback-2026-06-01`. Under that beta, setting `fallbacks` to `"default"` fails.

She has two ways out. She can send `server-side-fallback-2026-07-01` and keep `"fallbacks": "default"`, or she can go back to a list of entries, which holds three at most. The same message appears for any string other than `"default"`, so the spelling is worth a look too.